**Q: I'm new to Anthropic's small-business plugin. Does the inventory skill come with any list of things that commonly go wrong?**

It does. The inventory-planner skill, part of the small-business plugin in the GitHub repository anthropics/knowledge-work-plugins, includes a file called `reference/gotchas.md`. It lists nine inventory mistakes, and each comes with a reason it matters, a bad example and a good example. The mistakes include counting a stockout as zero demand, ordering into a one-week spike, forgetting stock already on order and quietly accepting a vendor substitution.

The file describes inventory errors as "slow and expensive." Its reasoning is that they show up as a missed sale or as a shelf nobody touches for two years.